Voice dictation reached Claude Code's agent view in v2.1.145. Agent view is the research-preview screen, opened with `claude agents`, that manages background sessions. Dictation was supported in two places. One was the dispatch input, where a prompt describes a new task to start. The other was the reply input of the peek panel, which is used to check on a session and answer it without attaching to the full conversation.